**Does `attestation: null` after an `attested` activity always mean someone cleared it?**

Not always. In the Compliance API's Security posture daily check, for a newest `attested`, `changed`, or `renewed` activity, `null` is Expected with:

- `control_failed`: `status` is `failed`, a status from the automatic check, or `not_attested` from `review_date` (UTC) on. Act once when `status` leaves `failed` from that date.
- `completed`: `status` is neither `not_attested` nor `failed` with a `null` `current_value`. Exception: an activity newer than your first run, first compared against `failed` with a `current_value`, is flagged immediately.
- `accepted_risk`: `status` is `passed`, `matches_profile`, or `exceeds_baseline`. Store a placeholder (a stand-in record).

If `status` is `failed` with a `null` `current_value`, a non-`control_failed` activity means a Failed attestation is missing from your store. Remaining cases were most likely cleared: store a placeholder and flag once.